During a code review of a sales research agent, a teammate notices that the cleanup logic would erase every saved account note if it were handed the top-level folder. The agent uses the memory tool on the Claude API, which stores Claude's files under the memory root, `/memories`, through a handler that the application implements. Its `delete` command removes directories recursively, so a call such as this one would remove everything:

```json
{
  "command": "delete",
  "path": "/memories"
}
```

The tool description tells Claude that it cannot delete or rename the `/memories` directory itself, and the handler should enforce that rule. Two checks are needed: reject a `delete` whose `path` is the memory root, and reject a `rename` whose `old_path` is the memory root. Directories beneath the root, such as `/memories/accounts`, can still be deleted or renamed.